The roadmap-update skill, part of Anthropic's product-management plugin in the GitHub repository anthropics/knowledge-work-plugins, takes a firm position on overcommitted roadmaps. When the commitments on a roadmap exceed the team's capacity, the skill says that something must give. Its instruction is: "Do not solve capacity problems by pretending people can do more — solve by cutting scope".